**A limit alert that sometimes never fires**

A newsroom tool has several agents fact-check an article in parallel, under a spending cap. The alert for hitting the cap works most days but occasionally stays silent. The developer's code watches each worker's stop reason for a sign of the limit.

In Claude Managed Agents, both threads and the session as a whole report a `stop_reason`, and the two can differ. When a thread's final request both crosses the budget cap and finishes its turn, that thread's `session.thread_status_idle` event reports `stop_reason: end_turn`. The session still reports `budget_reached`. Code that inspects only thread-level values can therefore miss the pause.

The fix is to key on the session-level value: trigger the alert when a `session.status_idle` event has `stop_reason: budget_reached`, and do not rely on thread-level reasons for this decision.